**Worked example: an older scvi-tools script and the 1.x API**

Suppose a researcher inherits an analysis script that prepares its dataset, `adata`, with this line:

```python
scvi.data.setup_anndata(adata, ...)
```

The troubleshooting guide for scvi-tools in Anthropic's bio-research plugin identifies that call as the 0.x way of setting up data. Under the current 1.x API, setup is called on the model class instead, so for an scVI model the line becomes:

```python
scvi.model.SCVI.setup_anndata(adata, ...)
```

While updating the script, the researcher also looks at the rest of the environment. The guide's recommended versions, dated late 2024, were scvi-tools 1.0.0 or later (`scvi-tools>=1.0.0`), scanpy from 1.9.0 (`scanpy>=1.9.0`), anndata from 0.9.0 (`anndata>=0.9.0`) and torch from 2.0.0 (`torch>=2.0.0`).

If something still fails after the change, the guide lists four places to turn. Reference material lives in the documentation at https://docs.scvi-tools.org/, with tutorials at https://docs.scvi-tools.org/en/stable/tutorials/index.html. Questions and reports can go to the Discourse forum at https://discourse.scverse.org/ or to the project's GitHub issues page, https://github.com/scverse/scvi-tools/issues.

Before posting, the researcher gathers what the guide asks a report to include: the value of `scvi.__version__`, the Python version, the entire traceback of the error, and a minimal example that lets someone else reproduce the failure.